**Summarizing "the first 40 messages" with on-demand compaction**

*Is an arbitrary slice fine, or does the boundary matter?*

The boundary matters. For on-demand compaction on the Claude API (beta `compact-2026-09-04`), send exactly the `messages` of a request you made earlier, not a slice picked by count. Two requirements sit behind the rule. First, the kept turns (those you retain after the summary) must directly follow the summarized messages, with no gap. Second, the first kept message must not be one the API would merge into the last summarized message. That covers a message with the same role as the last summarized one, and a `role: "system"` message. If message 40 and message 41 are both `user` messages, for example, your slice breaks the second requirement.